An open-source maintainer's chat client signs in fine with one customer's login service and fails with another's. The client looks for the service's endpoint list in a single kind of location, and the second service publishes it elsewhere.

This step is authorization server discovery in the Model Context Protocol (MCP) OAuth flow for HTTP-based transports. The MCP client picks an authorization server from those the MCP server trusts and fetches its metadata, a JSON document with fields such as `issuer`, `authorization_endpoint` and `token_endpoint`.

That metadata can live at an OAuth 2.0 Authorization Server Metadata URL (RFC 8414) or at an OpenID Connect Discovery URL. MCP clients must support both, and they must try the URLs in the order the MCP specification defines. The maintainer needs to add the missing discovery method and follow that order.